**Setting a caching target for a coding agent**

Eighty percent of input read from cache was common: roughly 72% of coding organization-days, each a single organization's daily agent traffic, cleared it on the Claude API in August 2026. The best tenth reached 95.9% or higher, slightly above the 94.2% to 94.8% of the best tenth among research, support, data and other agents. Past 25 prior tool calls, a six-hour coding sample showed under 1% of input uncached, 7% written and 92% read. Anthropic reports these as production cache-read share for prompt caching.